A team that wants to drop a CSV into Slack, ask something like "what's driving Q1 revenue?" and read a narrative report in the thread can follow a worked Python example from Anthropic. The analysis is done by a Claude Managed Agents data analyst agent, the one created in `data_analyst_agent.ipynb`. The Slack side runs on Bolt for Python, Slack's official app framework. The example appeared in the Claude Cookbook on April 8, 2026, under the title "Build a Slack data analyst bot with Claude Managed Agents".